A chief technology officer, Ingrid, already limits her engineers' AI spending and can see where the money goes. Her board now asks what the company gets in return.

Anthropic's framework for Claude Code on Google Cloud has three levers: control, track and prove. Control governs and apportions usage and costs. Track lets an organization visualize that spend. Ingrid has both, and what she lacks is prove, the lever that maps usage to return on investment (ROI). According to Anthropic, the Claude Code metrics that platform engineers care most about fall within three dimensions: usage, developer satisfaction, and impact. Ingrid organizes her board answer around those three, reporting how people use Claude Code, how engineers experience it, and what engineering outcomes it delivers.